**Catching every built-in tool result in a Bedrock session thread**

A client that wants to display or process the results of built-in tool calls while streaming a Claude Managed Agents (beta) session thread on Amazon Bedrock cannot watch for only one event type. Such a result arrives on the Stream Session Thread Events stream as either an `agent.tool_result` event or a `user.tool_result` event. Code that checks only for `agent.tool_result` would miss results delivered as `user.tool_result`, and the reverse also holds.